Before reading anything from a connected Google Drive, M365, Notion or Dropbox account, the skills in Anthropic's Small Business plugin direct Claude to establish that the account is the business owner's. The evidence can be a match between the account's email domain or display name and the business name or website domain in the `## Business context` block. It can also be the owner naming the folder or file during that session. This check is the first rule in `tenant-scope.md`, which limits a document store to the owner's own files.